**Where a customer-managed key lives on Claude Platform on AWS**

Customer-managed encryption keys (CMEK) let a workspace on Claude Platform on AWS use an AWS KMS key that you create. Two placement rules apply. The key belongs in the AWS account that hosts your organization, and its region must match the region of the workspace that will use it.

The key's type is also fixed. In the AWS KMS console, switch to the key's region, go to **Customer managed keys** and click **Create key**. The Configure key step needs these four selections:

| Option | Value |
| --- | --- |
| Key type | Symmetric |
| Key usage | Encrypt and decrypt |
| Advanced options > Key material origin | KMS |
| Advanced options > Regionality | Single-Region key |

The Add labels step then asks for an alias, for example `anthropic-cmek`.

Both the regionality and the alias matter again later. When the key is added in the Claude Console, Anthropic refuses multi-Region keys, so the Single-Region choice has to be right at creation. Anthropic also refuses alias ARNs. Although the wizard has you enter an alias, the value to hand over is the ARN of the key itself. To get it, open the new key under **Customer managed keys** and copy its ARN for whoever adds the key in Claude.